No file content travels inside the file entries of a Get chat messages response in the Claude Compliance API; a separate content endpoint supplies it. What a Claude Enterprise reviewer sees on the message is a description, like this documented user upload:

```json
{
  "id": "claude_file_01UaT9wBcDfGhJkLmNpQrSv7",
  "filename": "dashboard_mockup_v1.pdf",
  "mime_type": "application/pdf",
  "size_bytes": 482133,
  "md5": "56367e4d2705cc9c025ad07424e944f0",
  "created_at": "2026-04-10T08:09:10Z"
}
```

That object comes from the `files` array. In the same example, the tool-created files lack `created_at` but share the other five fields, and they are listed in `generated_files`.